Priya Raman runs an analytical lab where each machine exports results its own way. One bench produces PDF reports, another Excel workbooks, and a third plain text. She wants them all in one consistent shape without retyping anything.

The instrument-data-to-allotrope skill handles this conversion. It is part of the bio-research plugin in Anthropic's GitHub repository anthropics/knowledge-work-plugins. The skill accepts laboratory instrument output in four file types: PDF, CSV, Excel and TXT. It converts them into one of two forms. The first is Allotrope Simple Model (ASM) JSON, a standardized structure for instrument data. The second is a flattened 2D CSV table.

Priya can state which instrument produced a file, but the skill also supports auto-detection of instrument types, working from the contents of the file.